Anthropic's vendor-link application for zero data retention or Enterprise Frontier Safeguards (beta) on Claude varies for public bodies and universities. Public bodies and public universities add a government web page naming them and can skip the finance figure and majority owner. Private and public universities add an accreditation ID and can skip the registration number. Public bodies can skip registration details, but a separate legal entity, or a government-owned or controlled lab, enterprise or fund, still gives them. A government agency asked for a business check consults its account team or Anthropic support before starting it.